**My parser expects `stdout` and `return_code` on every code execution result, but they're missing when Claude edits a file. Is that a bug?**

No. Those fields belong to Bash results. In the Claude API's code execution tool, file operations go through the `text_editor_code_execution` sub-tool, and each operation has its own result shape:

- Viewing a file returns `text_editor_code_execution_view_result`, with `file_type`, `content`, `num_lines`, `start_line` and `total_lines`.
- Creating a file returns `text_editor_code_execution_create_result`, whose `is_file_update` field tells you whether the file already existed.
- Editing with `str_replace` returns `text_editor_code_execution_str_replace_result`, with `old_start`, `old_lines`, `new_start`, `new_lines` and `lines`, the last of which shows the change in diff format.

Branch on the result's `type` before reading any fields. The `lines` value of an edit looks like this:

```json
"lines": ["-  \"debug\": true", "+  \"debug\": false"]
```